**Checking cost and plan limits during a Claude Code session**

To see what a Claude Code session has cost, where your plan's usage limits stand, or your activity stats, type `/usage` at the prompt. People on Pro, Max, Ultra, Team and Enterprise plans get an extra breakdown showing what counts against those limits. When the session runs behind a Claude apps gateway that tracks spend, the spend through the gateway is displayed. Typing `/cost` reaches the same command as an alias, and the alias `/stats` does too, starting on the Stats tab.